**The `level` field in desk_agent**

`level` is the field that grades how much work a task takes in `desk_agent`, the auto-claims eval behind the Claude Cookbooks latency cookbook. Letters run A1 (a payment or full denial) to A2 (a partial denial or total loss). Quotes run B0 to B8 by how many of the policy manual's rules apply. Pre-screens run C0 to C4 by how many flagged prior claims the repair shop has in the ledger. The latency notebook's blended figures give each of the three jobs a third of the weight and treat levels equally within a job, so readers should re-weight the per-job results for their own traffic.